**EFS bucket attach: delay before it takes effect**

An attach tells Anthropic to store a workspace's Sealed Safety Data in your own bucket under Enterprise Frontier Safeguards (EFS, in beta), but it doesn't take effect right away. In the meantime, Sealed Safety Data from a workspace that had no safety data bucket might go to Anthropic-managed storage. Anthropic's servers don't all pick up the change at once. For that reason, send only test requests with no sensitive data until 10 minutes after the first new object arrives in the bucket.